**Troubleshooting: `session.error` for an MCP server in Claude Managed Agents**

*Symptom.* A session in Claude Managed Agents (beta) is running, but its event stream contains a `session.error` event about a Model Context Protocol (MCP) server. Read `mcp_server_name` to learn which server failed; the event also includes a `retry_status`. The error type narrows the cause.

*If the type is `mcp_connection_failed_error`,* the server was not reached. Possible causes:
- a network error
- a timeout
- an HTTP failure unrelated to authentication
- your organization has turned off the MCP connector

The last cause has a recognizable pattern. With the connector off, existing sessions keep going without their MCP tools, and this error is emitted for every MCP server at the beginning of every turn.

*If the type is `mcp_authentication_failed_error`,* authentication failed. Possible causes:
- the server rejected the credential supplied from the attached vault (a registered collection of credentials)
- the server needs authentication and no matching credential was configured
- an OAuth token refresh failed

*What to do next.* The response is up to your application. You can block further interaction with the session, trigger a rotation of the credential, or let the session carry on without that server's tools. The platform tries the connection again the next time the session moves from `session.status_idle` to `session.status_running`.